Whoever sets up Workload Identity Federation between Okta and the Claude API needs permission, in the Claude Console for their Anthropic organization, to create service accounts, federation issuers and federation rules. One of each makes up the Anthropic half of the configuration. The values can be sent to the Admin API, or entered in a Console wizard that creates the resources. The wizard opens from `platform.claude.com/keys/workload-identity` with **Connect workload**, followed by **Custom OIDC**.